**Q: Is multiagent orchestration always the replacement for agent-to-agent Claude API calls in a `limited` sandbox?**

Only under two conditions. In Claude Managed Agents (beta), sandbox calls that pass work between agents can be replaced by multiagent orchestration when the agents can run in the session's organization (the organization that runs the session) and when they can safely share a single sandbox along with its files and its vault credentials.

Suppose a planner agent hands tasks to a reviewer agent that has to stay in a different organization, or that shouldn't see the planner's vault credentials. Orchestration doesn't fit either case. Pick another route, such as a narrow custom tool that your application runs and whose input it checks, or a call made from your own machine, CI or servers.